Automatic caching in the Claude Messages API is enabled by a top-level `cache_control` field, and it puts the cache breakpoint on the last cacheable block. That placement fails when a static prefix is followed by a final block that changes on every request, such as one with a timestamp and the user message: the breakpoint lands on the varying block and gets no hits. For that structure, use an explicit breakpoint, meaning `cache_control` set directly on the last static block.